A Python service that writes alt text for online art galleries sometimes regenerates captions after its own bugs and wants those calls on the company's bill. Linked billing (Claude API, beta) supports this in the Python SDK in two forms, both passing the gallery's user profile ID.

Without `billing_policy`, the regular client works and the beta header is optional:

```python
import anthropic

client = anthropic.Anthropic()

message = client.messages.create(
    model="claude-opus-5-6",
    max_tokens=1024,
    messages=[{"role": "user", "content": "Hello, Claude"}],
    user_profile_id="uprof_01HV9Z",
)
```

Naming the payer explicitly requires the beta header:

```python
message = client.beta.messages.create(
    model="claude-opus-5-6",
    max_tokens=1024,
    messages=[{"role": "user", "content": "Hello, Claude"}],
    betas=["user-profiles-billing-2026-10-01"],
    user_profile_id="uprof_01HV9Z",
    billing_policy={"type": "billing_policy", "bill_to": "self"},
)
```

The service sends either call as its operator service account, the company's own credential for these requests. An organization that Anthropic has limited to billing customers gets `linked_billing_required` from both.